Baseline replacement happens in a measured latency search when the current setup fails the quality bar. The search normally compares many latency changes to a Claude API workload against that setup on an eval. If the setup misses the bar, the first job becomes finding a configuration (a combination of model, effort and thinking) that clears it. That configuration then serves as the baseline for the rest of the search.